**Setting a content type or uploading by path from Ruby**

To specify the content type of a file upload in the Anthropic Ruby SDK, a developer uses the `FilePart` class, which gained that support on 2025-05-15 in release 0.1.0-beta.7. Supplying a file by its path instead of a raw IO handle arrived earlier, when release 0.1.0-beta.2 began taking `Pathname` objects on 2025-04-09.